**Outcome passed. Where's my CSV?**

Outcomes in Claude Managed Agents (beta) have no delivery channel of their own; they use the standard session-outputs mechanism. The agent writes its deliverables to `/mnt/session/outputs/`. Wait until the session is idle, then fetch the files through the Files API with `scope_id=session.id`, which scopes the request to that session. The `files.list` call needs the `managed-agents-2026-04-01` header when you use `scope_id`.

Check what kind of environment the session ran in before you go looking. Self-hosted sandboxes have no `/mnt/session/outputs/` directory, so an agent there doesn't write to that path and this retrieval route doesn't describe that setup.